Environment variable credentials keep a secret's real value out of the sandbox on a self-hosted Claude Managed Agents server. The sandbox sees a placeholder, and the agent's commands use it to call a service. As those requests pass through the egress gateway, the proxy between sandboxes and the internet, the gateway inserts the real value for the hosts that the credential lists. Turn the gateway on first, since your server accepts this credential type only while the gateway is enabled.